Nobody has touched the deployment script of a garden-design chatbot since the team joined the early release of Claude's trace export. The maintainer has no time for a rewrite this quarter and asks whether the script is about to break.

It keeps working. The script calls the telemetry destinations API, which manages the OTLP endpoints that receive OpenTelemetry spans from the Claude API, and it sends the beta header:

```
anthropic-beta: telemetry-destinations-2026-08-11
```

Requests with this header still succeed, including those from SDK and CLI versions released during the beta. The header decides the response format. With it, responses keep the beta's field names, such as `delivery_health.last_error`. Without it, they use the new names, such as `delivery_health.traces.last_error`.

When the maintainer does migrate, the change is to remove the header and update the code that reads responses to use the new names.